**How to handle Claude API errors in Python**

Wrap the call to `client.messages.create(...)` from the Claude API Python SDK in a `try` block, then list the `except` clauses from the narrowest class to the broadest.

```python
try:
    msg = client.messages.create(...)
except anthropic.NotFoundError as e:          # 404 - e.g. bad model ID
    ...
except anthropic.RateLimitError as e:         # 429 - back off and retry
    ...
except anthropic.APIStatusError as e:         # any other non-2xx HTTP response
    print(e.status_code, e.message)
except anthropic.APIConnectionError as e:     # network failure before a response
    ...
```

1. Start with `NotFoundError`. A 404 can come from a bad model ID, for example, and repeating the request will not fix it.
2. Give `RateLimitError` its own clause, where a 429 leads to backing off and retrying.
3. Use `APIStatusError` for every remaining non-2xx response. The exception carries `status_code` and `message`.
4. End with `APIConnectionError`, raised when the network fails before any response arrives.

Add a clause for any other category that your code treats differently. The Python SDK offers `BadRequestError` for 400, `AuthenticationError` for 401, `PermissionDeniedError` for 403, `UnprocessableEntityError` for 422 and `InternalServerError` for 500 and above. Place them ahead of the `APIStatusError` clause so that specific classes are tested first.

The main division is between retryable failures (429, 500 and above, network) and non-retryable ones (the other 4xx statuses). One broad `except` merges them and throws away the per-status information. When porting this handler to the TypeScript SDK, remember that `APIStatusError` is absent there; `APIError` is the base class both SDKs have.